**Why users can't add or remove a bundled connector**

A user of Claude Desktop on a third-party (3P) deployment who wants the bundled GitHub MCP server has no way to turn it on personally, even though the server ships inside the app. Likewise, a bundled server that an administrator deployed stays in place, because users cannot take it away. The same holds for the bundled Microsoft 365 and web search servers. The only thing that activates any of these built-in servers is an administrator's `managedMcpServers` entry.